**Questions and answers about the Zoom plugin's `zoom-general` skill**

*Where is it, and what is it for?* The file is `partner-built/zoom-plugin/skills/general/SKILL.md` in Anthropic's knowledge-work-plugins GitHub repository. It is background reference for Zoom questions that span products: shared platform guidance, comparisons of app models, authentication context, scopes, marketplace considerations and API-vs-MCP routing.

*Should it be the starting point?* The plugin's workflow skills are preferred first. `zoom-general` is intended for the stage after the workflow is clear.

*How is it set up to be invoked?* It is marked `user-invocable: false`. Its trigger list includes "which zoom sdk", "choose zoom api", "zoom scopes", "zoom platform", "zoom integration", "getting started", "marketplace", "cross-product" and "api vs mcp".

*Which skills does it name for individual Zoom products?* Team Chat apps go to `zoom-team-chat`. Zoom Phone work (Smart Embed, Phone API, webhooks, URI flows) goes to `phone`. `contact-center` takes Contact Center apps and channel integrations, `virtual-agent` takes Virtual Agent web and mobile chatbots, and `zoom-cobrowse-sdk` takes collaborative browsing for support. Preflight diagnostics of browser, device and network before join belong to `probe-sdk`.

*What does it say about Rivet SDK?* It describes Rivet as a Node.js framework bundling Zoom auth handling, webhook receivers and typed API wrappers, covered by the `rivet-sdk` skill.

*When does Rivet come up?* At an optional checkpoint, when a user begins planning a server-side integration with auth, webhooks and API calls. The skill instructs Claude to ask first whether the user wants Rivet for faster scaffolding or direct OAuth + REST. Accepting yields `rivet-sdk` + `oauth` + `rest-api`. Declining yields `oauth` + `rest-api`, plus `webhooks` or a product skill where needed.